When a federation rule is enabled for a workspace through the Anthropic Terraform provider, which is in public beta, the resulting resource's identifier is the workspace's own tagged ID. In the documented example, tagged workspace IDs carry the `wrkspc_` prefix. That value is exposed as a String that cannot be set in configuration: the read-only `id` attribute of `anthropic_federation_rule_workspace`.